**Why the Claude Code allowlist doesn't stop `--plugin-dir`**

*Q: Our marketplace allowlist is locked down, yet a developer loaded a plugin from a local folder with `claude --plugin-dir ./x`. Shouldn't the allowlist have caught that?*

It wouldn't, because `strictKnownMarketplaces` governs marketplace sources and doesn't cover the `--plugin-dir` flag, which loads a plugin for the session only. The managed setting that blocks the flag is `disableSideloadFlags`. Add it to your managed settings alongside the allowlist:

```json
{
  "disableSideloadFlags": true
}
```

Once a machine has this policy, running `claude --plugin-dir ./x` exits with a message naming `disableSideloadFlags`. An organization that wants both marketplace sources and local plugin directories restricted needs both settings.